**For our runbook I wrote: "`deletion_not_run` means the project is untouched." My teammate flagged it. Who's right about this Compliance API error?**

Your teammate is. The message, "The delete was not run, and nothing was deleted.", reports on one request: the one that received this 503. It says nothing about previous calls. An earlier request against the same project in the new projects experience might have deleted some of the project's sessions, or might already have deleted the project itself.

A more accurate runbook line would be: "This call deleted nothing. Check the project's current state, since earlier calls may have removed part or all of it." Follow it with the retry rule: use exponential backoff if the `x-should-retry` header is `true`, and don't retry if it is `false`.